Devon is defining a dozen small helper tools for an events company's Python agent. He has been writing out a long nested description for every tool's inputs, even for one that needs only some text, a number, and an on/off switch.

The `input_schema` argument of the Python Agent SDK's `tool()` decorator, which defines MCP tools, accepts three forms. The recommended one is a simple type mapping from field names to Python types, and it covers his case in a line:

```python
{"text": str, "count": int, "enabled": bool}
```

The second form is JSON Schema format, intended for complex validation such as setting a minimum on an integer. The third is a TypedDict class, a typed schema whose `NotRequired` keys are left out of `required`. Devon rewrites most tools with the simple mapping and keeps the longer forms for tools that need validation rules or optional keys.